**Claude API: models for the browser and computer toolsets**

The Claude API runs the browser and computer use SDK toolsets in beta, by way of the Messages API. These Python and TypeScript classes connect Claude to a developer-supplied browser or desktop. The supported models are Claude Fable 5.2, Claude Mythos 5.2, Claude Fable 5.1, Claude Mythos 5.1, Claude Fable 5, Claude Mythos 5, Claude Opus 5.6, Claude Opus 5.5, Claude Opus 5, Claude Opus 4.8, Claude Sonnet 5.6, Claude Sonnet 5.5, Claude Sonnet 5 and Claude Haiku 5.5.